**Q: I came across a contract review skill in Anthropic's knowledge-work-plugins repo. What does it actually do, and can I treat its output as legal advice?**

The review-contract skill is part of the Legal Productivity Plugin in Anthropic's GitHub repository anthropics/knowledge-work-plugins. It reviews a contract against your organization's negotiation playbook, the set of positions your team takes on contract terms. The skill analyzes each clause, flags deviations from the playbook, generates redline suggestions (proposed edits to the wording) and provides business impact analysis.

You should not treat the result as legal advice. The skill itself states that it assists with legal workflows but does not provide legal advice, and that all analysis should be reviewed by qualified legal professionals before being relied upon.